**My boss wants to cite Armanino's results with its Claude document request explainer. What are they, and are they firm results?**

Anthropic's case study presents them as expected benefits, so cite them with that qualifier. The document request explainer, Armanino's first Claude-powered use case, writes notes telling audit clients why a document was rejected. Four benefits are listed for it: a 65% reduction in time spent writing rejection notes, a 60% decrease in the need for follow-up clarifications, thousands of hours saved across the firm annually, and 90% of users reporting that they feel more confident when using the AI-assisted feature. AJ Yawn of Armanino also recalled glowing feedback when the team demoed it.